Outputs that "feel closer to human reasoning and expression" were the stated reason one startup used Claude primarily for content creation, with Claude Sonnet 4.6 doing most of its generation. Its chief executive added, "The depth, structure, and nuance make it particularly well-suited for thought leadership and long-form material." Both remarks appear in an Anthropic case study and belong to Raoul Plickat, who co-founded and leads Pressmaster.